Injury codes in ICD-10-CM can carry a 7th character (A, D or S) and X placeholders. When Claude codes a clinical note, it does not need to add these, because the ICD-10 Codes connector supplies them as part of a complete code. The code is meant to pass through untouched: not extended, not stripped, not reformatted, with a dot kept when present and never inserted when absent. This copy-exactly rule is in Step 3 of the icd10-cm-skill, in the healthcare plugin of the anthropics/healthcare repository.